**One command refused, then later commands run without a sandbox**

When Bash sandboxing can't initialize, Claude Code can reject the shell command Claude attempted and switch sandboxing off. From that point, Claude's remaining commands in the session have no sandbox around them. A restart of Claude Code gives sandboxing another try. For future failures, enabling `sandbox.failIfUnavailable` makes Claude Code refuse sandboxed commands instead of letting them run unsandboxed. The message that announces this state is `Sandboxing is disabled for the rest of this session`.